**Reporting "15 degrees" back to Claude**

Your weather function has returned `15 degrees` for a call that Claude made in a `tool_use` block with the `id` `toolu_01A09q90qw90lq917835lq9`. On the Claude Messages API, that output is sent under the `user` role. Copy the identifier into `tool_use_id`, put the output in `content`, and give the block the type `tool_result`:

```json
{"role": "user",
 "content": [{"type": "tool_result",
              "tool_use_id": "toolu_01A09q90qw90lq917835lq9",
              "content": "15 degrees"}]}
```